The macOS Reference Map is a reference file in the Meeting SDK macOS skill of the Zoom plugin for Claude, a partner-built plugin kept in the anthropics/knowledge-work-plugins GitHub repository. Its path there is `partner-built/zoom-plugin/skills/meeting-sdk/macos/references/macos-reference-map.md`. The file indexes two bodies of Zoom documentation. One is the Meeting SDK macOS docs at https://developers.zoom.us/docs/meeting-sdk/macos/, and the other is the API reference at https://marketplacefront.zoom.us/sdk/meeting/macos/annotated.html.